**What can be done to a store itself?**

A developer administering persistent memory for Claude Managed Agents can make a new memory store, fetch an existing one, change it, enumerate the stores in the workspace, lock one as read-only, or remove one permanently. Each task maps to an operation of the beta memory store API, in the same order: `create`, `retrieve`, `update`, `list`, `archive` and `delete`. Locking with `archive` is one-way and also keeps the store from being attached to new sessions.